An agent built on the Claude API keeps most of its equipment when a second model answers a refusal. The new model is able to call the advisor tool, the MCP connector and server tools, and the request's context editing and compaction still apply. Two exceptions need planning: a summary that gets declined isn't retried, and a tool runner that streams can fail after the switch, whereas a non-streaming one works. This describes `fallbacks` in the server-side fallback beta.